A university platform team operates two gateways for Claude. The first expects a token from the campus identity provider. The second shows its own login page. Mei-Ling, who writes the desktop profiles, is unsure whether both need identity provider details.

Only the first one does. In Claude Desktop on 3P, the `inferenceGatewayOidc` key describes an external identity provider whose token goes to the gateway as the Bearer credential. It is used with `inferenceCredentialKind` set to `interactive`, so the first profile carries both keys.

For the second gateway, she checks whether it runs its own sign-in and serves this address:

```
<baseUrl>/.well-known/oauth-authorization-server
```

If so, `inferenceGatewayOidc` should be left unset. The key is deprecated but keeps working. Its successor, `inferenceIdpOidc`, pairs with `external-idp` as the credential kind.